**`CLAUDE_CODE_DISABLE_MOUSE`**

`CLAUDE_CODE_DISABLE_MOUSE=1` opts Claude Code's fullscreen rendering (a research preview) out of mouse capture, so your terminal handles text selection natively. It suits people who rely on native selection all the time.

```bash
CLAUDE_CODE_NO_FLICKER=1 CLAUDE_CODE_DISABLE_MOUSE=1 claude
```

You keep flicker-free rendering, flat memory usage, and keyboard scrolling with `PgUp`, `PgDn`, `Ctrl+Home`, and `Ctrl+End`. You lose click-to-position-cursor, click-to-expand, URL clicking, and wheel scrolling inside Claude Code.